While you are still iterating on a custom Agent Skill, editing the version ID in your test code after each upload is unnecessary. A Claude Messages API request can follow the newest version by itself when its Skill entry in `container` reads `{"type": "custom", "skill_id": "skill_01AbCdEfGhIjKlMnOpQrStUv", "version": "latest"}`. The value doing that work is `"latest"`, which is meant for development. Swap it for a pinned version ID before the integration goes to production.